**Q: Ticket ownership agent. Does the Agent SDK workshop have one, and how many sub-agents does it take?**

It has one, and it takes a single sub-agent. The Escalation router idea in Anthropic's Agent SDK workshop (anthropics/agent-sdk-workshop) looks at a ticket and decides which team or person owns it.

The sub-agent is `classifier`. The tools come from two of the workshop's tool categories, `support` and `knowledge`. Escalation router belongs to the group of ten ideas that work with the existing tool library, so no extra tool has to be written. If your input is employee questions to be routed against internal docs, the closer idea is the Internal help desk.